**Diagnosing a canceled or failed exchange with the identity provider**

When a sign-in to Claude for Government is canceled, or when the exchange between Claude for Government and the agency's identity provider breaks down, the person reaches a page titled **Sign-in not completed**. Because either situation leads to the same page, tenant administrators narrow it down with **Test sign-in**. That test reports the probable reason for the failure.